**How "Bring what you can" resolves conflicting settings in Claude Enterprise**

"Bring what you can" is one of two options offered when an organization on Claude Enterprise claims its email domain, and it brings movable data from a personal Claude account into the organization's workspace. For a user who has both a personal account and an existing Enterprise account, the two sets of settings may differ. If the personal and organization settings conflict, the organization's settings apply. The option isn't offered where the organization has turned on HIPAA readiness or customer-managed encryption keys (CMEK).